The `computer_toolset_20260801` toolset, which declares one member tool per computer action on the first-party Claude API, allows a single turn to carry several member calls. They run sequentially in block order. After the first failure, the remaining calls are not run. Each is answered with `is_error: true` and the contract's `"Not executed: …"` text, since every later action assumed the earlier one worked. Anthropic's computer-use-best-practices README calls this the batching that `computer_batch` provides for the explicit tool, done natively, and the demo's `loop.py` shows it.